**Replying promptly to paused tool calls in Claude Managed Agents**

An event loop that only watches for the end of a run is incomplete. While a Claude Managed Agents session is working, the agent may make a tool call that pauses for confirmation, and the client has to respond on arrival of that call's event instead of putting it off. Such calls are recognized by `evaluated_permission` being `ask` on the tool-use event. None of them may be skipped: each one gets its answer through the `user.tool_confirmation` event.